Basic retrieval-augmented generation (RAG) is how an LLM such as Claude usually searches a collection of documents, but it has limits. It might be insufficient when the documents are large or when precise information retrieval is crucial. In either situation, consider summary indexed documents, an advanced RAG approach in which Claude summarizes each document concisely and then ranks those summaries by their relevance to the query.